Priya manages a support team and has never opened a position herself. She knows recruiting will want details, but she isn't sure which questions to answer first or how the final document should be laid out.

The skill she wants is `/recruiting-pipeline`, part of the Human Resources plugin for Claude Cowork. It runs the hiring-manager intake, meaning the structured conversation about what the job involves, and produces a complete role specification. Priya doesn't need to design the interview, because the skill comes already structured to ask the intake questions in order and to write to a spec template. After adding the plugin, she points Cowork at the folder holding her role spec template and runs:

```
/recruiting-pipeline
```

If her admin manages plugins and this one isn't available yet, a plain prompt asking Cowork to walk her through the intake works without it.